**I want my hillclimb report grouped by programming language but still filterable by difficulty. How?**

Order the `tags` array with the language first. In hillclimb state schema v2, `tags` on an `Example` (one eval case in `state.json`) is an ordered list of strings. The report UI clusters rows by `tags[0]`, the primary grouping key, which does the job that the single `category` field did in schema v1. Anything after the first position serves as a secondary filter.

```json
{
  "id": "bug-7",
  "prompt": "Fix the off-by-one error in this loop.",
  "tags": ["rust", "hard"],
  "results": {}
}
```

This case lands in the `rust` cluster and can be filtered by `hard`. Swapping the two entries would group it under `hard` instead.